# `inferenceBedrockAwsDir` in Claude Desktop

`inferenceBedrockAwsDir` is the Claude Desktop key that names another folder for the AWS files in place of `~/.aws`. For SSH remote sessions on Amazon Bedrock that sign in with the host's profile, set it to a folder under the user's home directory, such as `~/corp-aws`, and not to the home directory itself. The key applies to both the host and the device, so the device's files must be in that folder too. With another folder and no `inferenceBedrockProfile`, the Claude Code engine uses the profile `default`.